**The "HIPAA configured" label in Claude Desktop**

"HIPAA configured" is the label that Claude Desktop shows in its title bar to confirm local HIPAA coverage for a member of a Claude Enterprise organization. Restart the app before looking for it, and on a Mac, open the sidebar to see it. The label confirms local coverage only. Whether the unified HIPAA configuration is applied is a separate question, answered in Organization settings > Data and privacy.